**Symlinks in `org-plugins/`**

Symlinks in `org-plugins/`, the system-wide organization plugins directory of Claude Desktop on 3P, are handled in two ways. If a plugin's folder is itself a symlink, Claude Desktop follows it. The link's target, the target's contents, and the folders that hold it then need the same protection as `org-plugins/`, which only administrators should be able to create or modify. Inside a plugin, Claude Desktop skips any symlink that points outside the plugin.